The Invezgo connector for Claude, which serves Indonesia Stock Exchange (IDX) data, lists its tools by name in the Claude marketplace. Among them are `above-five-percent`, `above-one-percent`, `insider`, `free-float`, `broker-stalker`, `broker-stalker-list`, `candle-brokers`, `inventory-broker`, `intraday-inventory`, `flow-of-funds`, `footprint`, `financial`, `disclosure`, `calendar` and `information`. The listing states that all of the connector's tools are read-only.